The Virtual Agent iOS reference map in the partner-built Zoom plugin (Anthropic's knowledge-work-plugins repository on GitHub) describes how the Zoom Virtual Agent iOS samples handle URL routing. In its words, "URL routing policy is split between delegate interception and message-handler command processing." The map therefore names two mechanisms that share the policy, and it lists the split among its observed sample patterns.